A mobile developer, Aiko, has a few private habits she wants Claude Code to know about on one project, such as which simulator she tests on. They don't belong in the instructions her team commits, and she also wants to know where her notes land relative to the team's.

`CLAUDE.local.md` is the place for them. It holds private per-project preferences, sits at the project root beside the shared `CLAUDE.md` instruction file, and should be added to `.gitignore` so it isn't committed.

Inside any single directory, Claude Code appends `CLAUDE.local.md` after `CLAUDE.md`. The team's instructions are read first, and Aiko's personal notes are the final thing Claude reads at that directory level. Both files reach Claude's context, because Claude Code concatenates instruction files and neither one replaces the other.